**Why did the run stop after a `ToolError`?**

A developer raises what is normally a recoverable error, yet the agent's run ends and Claude sees no error result. In a custom driver for the beta browser toolset (Python and TypeScript SDKs), check where the exception came from. `ToolError` keeps a run alive when a browser action raises it, but not when the state report method does. Every exception from that method is answered with `ToolsetUsageError`, which stops the run. The method is `_browser_state` in Python and `browserState` in TypeScript.